**Why Claude Science may need the desktop app to reach your machine**

In some organizations, a message sent from a browser or a phone won't run Claude Science code on a member's computer or SSH machine. Only messages sent from the Claude desktop app on the member's computer do. An Owner can allow both places, the member's own computer and SSH, provided the organization's encryption key isn't limited to only some workspaces. These rules apply to organizations that use customer-managed encryption keys (CMEK).